**Checklist for a Compose memory change on self-hosted Claude Managed Agents**

After a new memory limit for the server is written into `docker-compose.yml`, four steps put it into effect:

1. Let sessions go idle and let their sandboxes stop, which protects running sessions and unsaved memories.
2. Open a shell where no proxy variables and no variables beginning with `ANTHROPIC_`, `CMA_`, or `SSL_CERT_` are set.
3. Recreate the container, reusing the `COMPOSE_FILE` value or `-f` options from the stack's original start:

   ```bash
   docker compose up -d --force-recreate cma-server
   ```

4. Confirm that `docker compose ps cma-server` displays `healthy`.